**`/teleport` used to give me `Unknown command` on our company setup, so I assumed it didn't exist. Now it prints a policy message. Was the command just added?**

That `Unknown command` reply was how older Claude Code versions responded when your organization had cloud sessions turned off. Before v2.1.268, submitting a command that needs cloud sessions, such as `/teleport`, `/remote-env`, or `/web-setup`, returned `Unknown command` in that situation. From v2.1.268 on, those commands state the real cause:

```text
Cloud sessions are disabled by your organization's policy. Contact your organization admin to enable them.
```

The same message appears when you create a cloud session from the terminal. It means the organization's `allow_remote_sessions` policy is off. Local sessions remain available for your work.